A business name can hint that a payee is a corporation and therefore possibly exempt from receiving a 1099-NEC, but a hint is left for an accountant to verify in Anthropic's sample workflow. Two sample vendors show this. One ends in "Inc." and is marked likely corp-exempt; the other contains "Solutions" and is marked as possibly a corp. Both remain candidates, counted as "Corporation exemption review needed: 2 (Apex, Spark)" in the year-end 1099 example of the Small Business plugin's tax-season-organizer skill.